Ingrid's pet-food company writes in short, dry sentences, and she worries that drafts from a webinar will read like any other brand's marketing. Her workaround has been a list of adjectives such as "warm but witty," which never quite captures the style.

With Claude Cowork, the way to get the brand's own voice is to point at real examples. The drafting skill already knows generic marketing register, so the prompt should name where the published posts live. Ingrid's blog is in HubSpot, so she adds the HubSpot connector, which lets Claude read published blog posts, and includes this in her prompt: "Match the voice of our recent HubSpot posts."

Naming HubSpot sends Claude to read those posts through the connector and mirror their sentence length and structure.